**Q: Half of what goes into my decks lives in Drive folders and email threads. Does Anthropic's session on Claude for Excel and PowerPoint say anything about pulling that material in?**

It does. Anthropic's on-demand webinar "Best Practices: Claude for Excel and Claude for PowerPoint" includes a topic on connecting Claude to the tools a person already uses. This is done with connectors, which link Claude to other tools, and Anthropic names Google Drive and Gmail along with "dozens of other enterprise tools." With these connectors, Anthropic says, users can bring live data and context directly into their decks and spreadsheets without switching between apps.